Testing Linked billing (beta) isn't free: the test organization that you link is charged real money, like any other customer. To send it a billed request from Python, add three arguments to an ordinary message request and use the SDK's beta method, `client.beta.messages.create`.

```python
client = anthropic.Anthropic()

message = client.beta.messages.create(
    model="claude-opus-5-6",
    max_tokens=1024,
    messages=[{"role": "user", "content": "Summarize this ticket."}],
    betas=["user-profiles-billing-2026-10-01"],
    user_profile_id="uprof_01HV9Z",
    billing_policy={"type": "billing_policy", "bill_to": "user_profile"},
)
```

Replace `uprof_01HV9Z` with the profile that holds the connection.